Ben, a QA engineer, is adding tests for a new module that calls Claude. The repository's test suite was set up for front-end components, so every Jest test runs in a simulated browser, and he wonders whether the new tests can share that setup.

The module uses the Anthropic SDK for TypeScript (`@anthropic-ai/sdk`), and its Jest support comes with two conditions. Jest must be version 28 or greater, and the tests must run in the `"node"` environment. The `"jsdom"` environment, which is what his component tests use, is not supported at this time.

Ben first confirms that the project's Jest version is at least 28. He then arranges for the tests that load the SDK to run in Jest's `"node"` environment, while the component tests that never touch the SDK stay in `"jsdom"`.